# How to run a token server for the Zoom Cobrowse SDK

Customers and agents in a Zoom Cobrowse session both authenticate with a JWT, a signed token. These steps follow the quick start in the zoom-cobrowse-sdk skill from the partner-built Zoom plugin in anthropics/knowledge-work-plugins.

1. **Confirm access.** Because Cobrowse is a feature of the Zoom Video SDK and not a separate product, you need a Zoom Workplace account with SDK Universal Credit and a Video SDK App in Zoom Marketplace. Take the Cobrowse SDK credentials from that app's Cobrowse tab.

2. **Install and start Zoom's official sample.**

```bash
git clone https://github.com/zoom/cobrowsesdk-auth-endpoint-sample.git
cd cobrowsesdk-auth-endpoint-sample
npm install

cat > .env << EOF
ZOOM_SDK_KEY=your_sdk_key_here
ZOOM_SDK_SECRET=your_sdk_secret_here
PORT=4000
EOF

npm start
```

3. **Keep the secret on the server.** The SDK Secret is what signs the JWTs, so it must never be exposed client-side. The SDK Key is different: it is public, appears in the CDN URL, and is used as the JWT `app_key` claim.

4. **Request a token.** Send a POST whose JSON body carries `role`, `userId` and `userName`. A `role` of 1 means customer and 2 means agent. The reply is a JSON object whose `token` field holds the JWT. A customer page in the skill's example asks like this:

```javascript
const response = await fetch("https://YOUR_TOKEN_SERVICE_BASE_URL", {
  method: "POST",
  headers: { "Content-Type": "application/json" },
  body: JSON.stringify({
    role: 1,
    userId: "customer_" + Date.now(),
    userName: "Customer"
  })
});
const { token } = await response.json();
```